**Self-test: choosing the right control in a Google Cloud federation rule**

These questions cover Anthropic Workload Identity Federation (WIF) rules, which decide whether a Google-signed identity token can be traded for a Claude API access token.

**1. Pair each requirement with a setting.** (a) Fix the service account's stable ID. (b) Fix its readable address. (c) Refuse tokens intended for a different consumer. (d) On Google Kubernetes Engine (GKE), accept only one project's nodes.

*Answer:* (a) `claims.sub`, (b) `claims.email`, (c) `audience`, (d) a `condition`, for `format=full` tokens.

**2. Write the expression that limits a GKE rule to the project `my-project`. Which tokens is it for?**

*Answer:* `claims.google.compute_engine.project_id == "my-project"`, added as the rule's `condition`. It applies to identity tokens requested with `format=full`.

**3. A rule already pins `claims.sub`. What changes when `claims.email` is added?**

*Answer:* The token now has to satisfy two checks, one on the numeric ID and one on the address, such as `inference-worker@my-project.iam.gserviceaccount.com`. A match on only one of them is not enough.

**4. After that change, what must the workload's request to the Google metadata server include?**

*Answer:* `format=full`, so that the token contains the `email` claim:

```text
GET http://metadata.google.internal/computeMetadata/v1/instance/service-accounts/default/identity?audience=https://api.anthropic.com&format=full
Metadata-Flavor: Google
```

**5. A team wants to be able to withdraw staging's Claude API access and leave production running. How should it arrange its rules?**

*Answer:* It adds one federation rule for staging and another for production. Revoking the staging rule then has no effect on production.